**Pass the function, not its result, in Python AWS federation**

For the Anthropic Python SDK to call AWS STS anew at every refresh, it needs the function that fetches the token:

```python
import anthropic
import boto3

def get_sts_web_identity_token() -> str:
    resp = boto3.client("sts", region_name="us-east-1").get_web_identity_token(
        Audience=["https://api.anthropic.com"],
        SigningAlgorithm="RS256",
        DurationSeconds=300,
    )
    return resp["WebIdentityToken"]

client = anthropic.Anthropic(
    credentials=anthropic.WorkloadIdentityCredentials(
        identity_token_provider=get_sts_web_identity_token,
        federation_rule_id="fdrl_...",
        organization_id="00000000-0000-0000-0000-000000000000",
        service_account_id="svac_...",
        workspace_id="wrkspc_...",
    ),
)
```

The function name appears with no parentheses after `identity_token_provider=`. That argument and the four IDs for Claude API Workload Identity Federation all belong to `WorkloadIdentityCredentials`.